A DevOps engineer's install script launches several other programs, and her team uses both Macs and Linux machines. She asks whether those child programs stay confined and what does the confining on each system.

Anthropic Sandbox Runtime (`srt`) uses OS-level primitives to enforce restrictions that apply to the entire process tree, so programs started by the sandboxed command are covered along with the command itself. The mechanism depends on the platform. On macOS, `srt` uses `sandbox-exec` with Seatbelt profiles, the sandbox rule sets that it generates dynamically. On Linux, it uses bubblewrap for containerization with network namespace isolation. Her team does not choose the primitive in the command; on either system they pass the command to `srt`, as in `srt "cat README.md"`.